Compliance API alerting for a Claude Enterprise MCP tunnel should cover five activities:

- `tunnel_certificate_added` and `tunnel_certificate_revoked`, for a certificate authority (CA) added or revoked
- `tunnel_token_minted` and `tunnel_token_revoked`, for a token created or revoked
- `tunnel_archived`, for an archived tunnel

These alerts depend on the Compliance API being turned on, and they aren't sufficient alone. The organization also checks the tunnel's CAs once setup is done and again on a schedule.